The prompt is finished at an online pet supply store: it holds a ticket's text and asks for a one-sentence summary and a category. What the developer lacks is the Python that sends it to Claude. Anthropic's ticket routing example uses the Messages API through the Python SDK:

```python
import anthropic

client = anthropic.Anthropic()
DEFAULT_MODEL = "claude-haiku-5-5"

message = client.messages.create(
    model=DEFAULT_MODEL,
    max_tokens=2048,
    output_config={"effort": "low"},
    messages=[{"role": "user", "content": classification_prompt}],
    stream=False,
)
```

Here `classification_prompt` is the filled-in prompt string, sent as a single user message. The model is Claude Haiku 5.5, the fastest and most cost-effective current model, which handles simple, high-volume classification at `low` effort. Streaming is off because the reply gets parsed whole. If the store's categories demanded deep subject matter expertise or complex reasoning, or grew very numerous, the larger Sonnet model would be an option.